The internal dashboard at a textile manufacturer only displays how Claude is set up in Slack, plus a few buttons for taking access away. Its developer skipped permission-error handling because nothing in it grants anything. Then a plain page load failed with `403` and no explanatory code.

The company's Claude organization uses a customer-managed encryption key (CMEK), and the dashboard calls the Claude Tag API (beta, Claude Enterprise only) on Bundles, which hold instructions, repositories, plugins, credentials, and domain entries. A CMEK organization can get `403` without adding anything, in three situations:

* A replacement of repositories or plugins that only removes
* Deleting a credential or domain entry
* Any request, reads included, in which case the `403` can carry no `error_code`

The dashboard therefore needs to handle `403` on every call and must not assume that `error_code` is present. The Anthropic account team can clarify what the organization can change.